**Q: I've been running sourcing events through Claude for Manufacturing, and I noticed the bid comparison reply has no tables in it, yet it prints whole emails. Is that deliberate?**

It is by design. The `supplier-quote-request` skill makes the reply a short prose summary covering the recommendation, the tradeoff, the open requirements and the next-step question. Tables are left out because the table is on the saved comparison page. Draft emails go the other way: every draft appears in full between its delimiters, since a draft is something the buyer sends and so is always in the reply. A direct question about the bids, such as "walk me through Example Plating at 200", is answered in the reply in full.